Skills and subagents are two of the three parts of a Claude Cowork plugin. Skills are encoded workflows, kept as markdown files, that tell Claude how a team does something. They can be invoked directly via slash commands or triggered automatically when Claude recognizes they are relevant. Subagents are autonomous workflows that Claude runs end to end without the user watching, for example an agent that monitors regulatory filings across jurisdictions and flags what is material to the business.